When a desk pet device doesn't show up for pairing with the Claude desktop app, press any button on it so that it is awake, and confirm in its settings menu that bluetooth is turned on. Those are the two checks that Anthropic's README for claude-desktop-buddy lists for the case where discovery in the Hardware Buddy window fails to find the stick.